**Design note: where the `ant` CLI departs from SDK credential order**

Scripts that use both the Anthropic SDK and the `ant` CLI should account for three places where the CLI chooses credentials or workspaces differently.

The SDK baseline has five ranks, and the first to produce a credential wins. Constructor arguments come first, followed by `ANTHROPIC_API_KEY` or `ANTHROPIC_AUTH_TOKEN`. Third is `ANTHROPIC_PROFILE`, which names a profile, meaning a configuration file. Fourth are the environment variables for Workload Identity Federation (WIF), the exchange of an identity provider's JWT for an Anthropic token. Last is the active profile from `<config_dir>/active_config`, with `default` as the fallback name.

**An extra rank for Google Cloud.** The CLI has settings for Claude Models on Google Cloud (Anthropic managed): the project, the workspace ID and the location. They come from `--google-cloud-*` flags or `ANTHROPIC_GOOGLE_CLOUD_*` variables. Their place is below the federation variables and above the active profile. Setting any single one is enough for the CLI to use them, and the credential then comes from Google Application Default Credentials.

**A flag outside the order.** Passing `--profile` does not follow the ranking. In the latest version of `ant`, API requests made with a profile chosen by this flag disregard `ANTHROPIC_API_KEY`, `ANTHROPIC_AUTH_TOKEN` and `ANTHROPIC_BASE_URL`.

**Workspace selection needs a profile.** With no profile, `ant` leaves `ANTHROPIC_WORKSPACE_ID` out of the WIF exchange. Scripts that target a specific workspace should define `workspace_id` inside a federation profile and select it through `ANTHROPIC_PROFILE`.